`traces.enabled` is a boolean on a Claude API telemetry destination, the beta resource that points an organization's OpenTelemetry export at an OTLP/HTTP collector. Its value states whether the destination receives traces. When it is false, the destination holds on to its other settings rather than losing them. On creation with `POST /v1/organizations/telemetry_destinations`, the field defaults to true and cannot be null.